Felix, a graduate student in economics, wants to try a chat-based spreadsheet analyst on his laptop but would rather be guided than work through every setup step alone. The assistant-ui × Claude Managed Agents quickstart in the anthropics/claude-quickstarts repository offers a guided route. From the repository, he runs:

```bash
cd managed-agents/assistant-ui
npm install
claude
```

Then he asks: "walk me through setting this up." Claude reads the project's `skill.md` and drives the whole setup. That file holds the setup walkthrough, the gotchas and debugging guidance for this quickstart. The README also lists a by-hand route for people who prefer to type the commands themselves. The only credential that the app needs is Anthropic auth.